Before promising a launch date, a platform lead at a car rental company lists where Claude runs: staff use a Claude Enterprise organization, the pricing service calls the API through Claude Platform, and two batch jobs use Amazon Bedrock and Google Cloud. She wants her prompt-screening service in front of all of them.

Inference hooks, which route governed prompts through an organization's AI security server for an allow or deny verdict, reach only the first. They are available to Claude Enterprise organizations. Claude Platform organizations, meaning API access through the Platform, are out of scope, and the feature is not available on Amazon Bedrock or Google Cloud.

Setup also needs the right person. Configuring Inference hooks requires the `organization:manage` permission, which only the Owner and Primary owner roles hold, so she must hold one of those roles or ask someone who does.